Tomás, a freelance web developer, keeps his terminal in a narrow strip next to his editor. Before he runs a security scan with a live display, he wonders how much room to give it.

The full-screen view of the Claude Security plugin for Claude Code, opened with `claude-security --tui`, needs a window of at least 30 columns and 8 rows. That size is the minimum. The view has a map, which draws the code as dots, and panels, which list such things as agents, components and verifier votes. The two show side by side at 94 columns or more, so Tomás should widen the strip to that size if he wants both in sight together. If the window stays small and no map appears, pressing `m` shows only the map.